**Auto-pagination in `client.messages.batches.list`**

In the Anthropic Python SDK, `client.messages.batches.list` wraps the list endpoint of the Message Batches API, Claude's interface for processing many Messages requests asynchronously. The endpoint itself returns paginated results. The SDK requests further pages whenever the iteration needs them, so an ordinary `for` loop moves through the Workspace's batches and contains no paging logic.

```python
import anthropic

client = anthropic.Anthropic()

# Automatically fetches more pages as needed.
for message_batch in client.messages.batches.list(limit=20):
    print(message_batch)
```